A game studio has finished a prototype, and its DevOps engineer, Tomasz, is tidying up. The prototype's workspace is still attached to one of the organization's federation rules, and he wants to take that single workspace off the rule.

He should call Remove Federation Rule Workspace in the Claude API. It uses the DELETE method, and its path needs two IDs, the rule's and the workspace's:

```
DELETE /v1/organizations/federation_rules/{federation_rule_id}/workspaces/{workspace_id}
```

The `federation_rule_id` identifies the rule, and the `workspace_id` identifies the workspace to remove from it. For authentication, Tomasz must present an OAuth access token that has the `org:admin` scope, which comes from `ant auth login --scope org:admin` or from a workload identity federation rule. An Admin API key will not be accepted for this request.